`contact-center/` is the folder of the `build-zoom-contact-center-app` skill in the partner-built Zoom plugin. At its top level are `SKILL.md` and `RUNBOOK.md`, along with `concepts/`, `scenarios/`, `references/` and `troubleshooting/`. The references cover versioning and compatibility, samples validation, and environment variables with standardized `.env` keys. Troubleshooting covers common drift and breaks. The `android/`, `ios/` and `web/` subfolders each hold their own `SKILL.md`, lifecycle concepts, examples, a reference map and common issues. The Android one shows the layout:

```
android/
├── SKILL.md
├── concepts/sdk-lifecycle.md
├── examples/service-patterns.md
├── references/android-reference-map.md
└── troubleshooting/common-issues.md
```